# Porting notes: a Boto3 script for Claude on Amazon Bedrock, rewritten in PHP and Ruby

A Python script calls Claude on Amazon Bedrock's `bedrock-runtime` endpoint through Boto3, the AWS SDK. It serializes the body itself, includes `anthropic_version`, names the model in `modelId`, and decodes the response by hand:

```python
import boto3
import json

bedrock = boto3.client(service_name="bedrock-runtime")
body = json.dumps({
    "max_tokens": 256,
    "messages": [{"role": "user", "content": "Hello, world"}],
    "anthropic_version": "bedrock-2023-05-31",
})
response = bedrock.invoke_model(body=body, modelId="global.anthropic.claude-opus-5-6")
print(json.loads(response.get("body").read()).get("content"))
```

Claude Opus 5.6 is a Covered Model, so its data retention requirement has to be met before this call.

The Anthropic SDKs replace the JSON handling with `messages.create`, where the model is an ordinary argument. Both ports below target Claude Opus 4.6. PHP takes the AWS key pair, region and session token as named arguments:

```php
<?php

use Anthropic\Bedrock;

$client = Bedrock\Client::withCredentials(
    accessKeyId: getenv('AWS_ACCESS_KEY_ID'),
    secretAccessKey: getenv('AWS_SECRET_ACCESS_KEY'),
    region: 'us-west-2',
    securityToken: getenv('AWS_SESSION_TOKEN'),
);

$message = $client->messages->create(
    maxTokens: 256,
    messages: [['role' => 'user', 'content' => 'Hello, world']],
    model: 'global.anthropic.claude-opus-4-6-v1',
);
echo $message->content[0]->text;
```

Ruby's version is shorter and spells the token limit `max_tokens`:

```ruby
require "anthropic"

client = Anthropic::BedrockClient.new
message = client.messages.create(
  model: "global.anthropic.claude-opus-4-6-v1",
  max_tokens: 256,
  messages: [{role: "user", content: "Hello, world"}]
)
puts message.content.first.text
```

The port changes who chooses the API version. Boto3 sends whatever `anthropic_version` the script writes. The latest Anthropic SDK sends `2026-10-21` by default, which models numbered 4.6 or lower don't support on Bedrock, and such requests can return a 400 error. For Claude Opus 4.6, install the last major SDK version before `2026-10-21` and pin it.